**We haven't decided whether to set `prefix_mismatch_behavior` in production. Does that change what we monitor?**

Yes. `thinking.block_binding.prefix_mismatch_behavior` is the Claude API setting, sent with the `thinking-binding-controls-2026-08-01` beta header, that decides what happens when a thinking block fails the prefix check because earlier content changed. It applies to models with preserved thinking, such as `claude-fable-5-2`.

One approach is to send `"error"`: log each 400 error saying a block is "bound to a different conversation", and handle it in code, switching that conversation to `"drop_block"` so it carries on. If you leave the setting unset instead, watch your production traffic for failing thinking that reached Claude, since a failure might not show up as an error.